What is the status of the flight, what is the weather for the trip, what should be packed, and what do the expenses look like? Claude can help with each of these questions, checking the first two, producing a packing list and going through expenses, after a user links the Tineo travel plugin. The user must hold a Tineo account.